Whoever grants permissions for a usage-reporting job on Claude Models on Google Cloud (Anthropic managed) has just one predefined IAM role that permits the request: `roles/claude.admin`. The job presents Google Cloud credentials, not an Admin API key, and sends its request to the organization-level base URL. What it reaches is the usage endpoint, the only endpoint of the legacy Usage and Cost API offered on that platform.